**Sequence of a written-consent session on an active matter**

This timeline follows the written-consent skill of the corporate-legal plugin (Anthropic's anthropics/claude-for-legal repository) for a user who has matter workspaces enabled and a matter already active. A written consent is a unanimous board or committee approval given without a meeting.

**Opening.** Claude is instructed to load the active matter's `matter.md` for matter-specific context and overrides. Files belonging to other matters are off limits unless `Cross-matter context` is `on`.

**Possible halt before drafting.** If the request pairs a major one-off action, such as a financing, with a same-day signature demand, the skill tells Claude to stop and to decline to mark the consent ready to sign. No drafting begins until the user explicitly selects one of two paths. In the first, the skill drafts, outside counsel reviews and signatures follow. In the second, the user states which outside counsel already on the deal reviewed and when, and the skill goes ahead, noting that outside counsel has the draft.

**Classification.** The action is identified and sorted as routine or review-flag. Review-flag actions call for an outside counsel warning and the user's confirmation before the session moves on.

**Precedent search.** The consents repository is searched for the nearest prior consent. Seed consents from `~/.claude/plugins/config/claude-for-legal/corporate-legal/CLAUDE.md` serve instead when there is no repository.

**Drafting.** Using that precedent as the base, the consent is written in the company's house format.

**Delivery.** The session ends with a consent draft, a signatory checklist and review prompts. Because workspaces are enabled, these outputs are to be written to `~/.claude/plugins/config/claude-for-legal/corporate-legal/matters/<matter-slug>/`.